Logs and traces of Claude API traffic are obtained in different ways with the Anthropic C# SDK. For traces, the SDK produces one OpenTelemetry span per request it sends, on the condition that your application registers the SDK's sources on its tracer provider by calling `AddSource("com.anthropic.sdk.csharp*")`. For logs, no logging option exists in the SDK. You supply a middleware instead, registering it in `Handlers` at client creation and building it with `Handler.Create()`.